**Case study: one queue, two kinds of task**

A team processes a large daily queue of data-lookup jobs on Claude Platform. Most jobs are routine and can be verified automatically, while a few are hard. The team picked a model by looking at a typical job, and the bill came in well above the estimate.

The estimate failed because the median job does not set the bill. The tail does, meaning the hardest tasks in the workload. Each task that a cheaper model fails is charged several times over: the tokens of the failed attempt, the retry, and any downstream cost of the failure. The remedy is to compare candidate models on the hardest tenth of the queue.

Failures are not the whole explanation. Anthropic ranked the 20 problems of a WideSearch run by cost and found 43% of the spend in the top two. The cheapest ten together made up 10%. Hard tasks absorb money even when they succeed.

The team therefore treated the two kinds of job separately. For the routine majority it tested Claude Haiku 5.5, which suits high-volume and latency-sensitive work with checkable outputs. Anthropic's measurement on a 79-task Claude Managed Agents set supports trying it: at `medium` effort, Haiku 5.5 passed 93% of attempts for about $0.011 USD per passed attempt, in a single run.

For the hard minority, the team turned to multimodel strategies, which bring in a second model. Anthropic measured them in two shapes, an advisor and an orchestrator. Their purpose is to spend frontier intelligence on the tail while the rest of the work avoids frontier rates.